`/usage` became the combined command in Claude Code 2.1.118, when `/cost` and `/stats` were merged into it. Neither of the older names was taken away. Both `/cost` and `/stats` remain as typing shortcuts, and each one opens the relevant tab of `/usage`. Typing either name therefore still works after the merge.